`view` is the text editor tool command that Claude uses through the Claude API to look at either a file or a directory. The request comes in a `tool_use` content block that includes a path. The developer's application extracts that path and acts on what it points to: file contents are read, and directory contents are listed. A directory request looks like this:

```json
{
  "type": "tool_use",
  "id": "toolu_02B19r91rw91mr917835mr9",
  "name": "str_replace_based_edit_tool",
  "input": {
    "command": "view",
    "path": "src/"
  }
}
```